`inference.metadata.user_id` (`CMA_INFERENCE__METADATA__USER_ID`) holds one identifier that a self-hosted Claude Managed Agents server sends as `metadata.user_id` with every model call. It applies to the `anthropic` and `foundry` providers, and to `gateway` with `format: anthropic-messages`. The server prints the value in its startup log. With the setting unset, the label `cma-server` is sent. There is no way to switch `metadata.user_id` off, so a provider or proxy that rejects it causes every model call to fail.